**Choosing where a Claude Code subagent stores what it learns**

How widely a subagent's persistent knowledge should apply determines its memory scope in Claude Code. Knowledge tied to one project and meant to be shared through version control goes in `.claude/agent-memory/<name-of-agent>/`, selected with `memory: project`. Project knowledge that should stay out of version control goes in `.claude/agent-memory-local/<name-of-agent>/`, selected with `memory: local`. Lessons useful in every project go in a folder under `~/.claude/agent-memory/` carrying the subagent's name, selected with `memory: user`. Auto memory must be enabled for any scope to work.

```yaml
memory: project
```